**Q: Our codebase is big and Claude Code eats a lot of memory. A teammate says running /compact now and then helps. Is that true?**

Your teammate is right. Using `/compact` regularly to reduce context size is the first of three recommendations for high memory usage with large codebases in the troubleshooting guide of Anthropic's claude-code-monitoring-guide repository. The second is to close and restart Claude Code between major tasks. The third is to add build directories to the project's `.gitignore` file, and the guide's example lists four of them:

```gitignore
node_modules/
dist/
build/
.next/
```